A baker who runs a small shop films short clips of her bread coming out of the oven and writes a few posts each week. She wants to prepare them ahead of time, set them to go out later, and know afterward that each one reached the place she sent it.

A1 Lane addresses this need. It is a plugin listed in the Claude marketplace at claude.com/marketplace/plugins/a1-lane, and its listing describes it as a way to "draft, schedule and publish social posts and videos, with a delivery receipt for every destination." The three verbs cover the stages of her week: writing the post, choosing when it goes out, and sending it. Videos are included alongside ordinary posts. Because A1 Lane gives a receipt for every destination, a post sent to three networks would have a delivery receipt for each of the three.